**Q: Suppose a Claude API response holds a text block followed by a `tool_use` block. In Anthropic's customer support chatbot example, does the customer get that text, or does the tool run?**

The tool runs. The Python method `process_user_input`, which handles each customer message, decides by looking at the final content block:

```python
if response_message.content[-1].type == "tool_use":
    tool_use = response_message.content[-1]
```

When that check passes, the method executes the tool, makes a follow-up API call and returns text from the follow-up response. When the last block is of any other type, no tool is executed, and the method returns the text of the first `"text"` block it finds:

```python
text_block = next(
    (block for block in response_message.content if block.type == "text"), None
)
```

If no text block exists, the method raises an exception.